Code that reads fetched documents from a Claude API response should expect PDFs in encoded form rather than as readable text. A text article retrieved by the web fetch tool arrives with a `source` of type `"text"` and media type `"text/plain"`. A PDF instead arrives as base64-encoded data, so the document block's `source` identifies it by the type `"base64"` and the media type `"application/pdf"`:

```json
{
  "source": {
    "type": "base64",
    "media_type": "application/pdf",
    "data": "JVBERi0x..."
  }
}
```